**We want each single-tenant deployment to call Claude with its customer's own token. Does it matter which scope the customer approved?**

Yes. In Linked billing, part of Claude Platform OAuth (beta), a per-customer credential is an OAuth access token that can bill only that customer. A customer who approved only the deprecated scope has no access token of their own, so there is nothing to hand to their deployment. Check what each customer approved before you plan the rollout.

Keeping a token current has its own condition. A refresh token requires **Offline access** to be on for your app and the customer to have approved `billing:attribution offline_access`.